**Matching a skill problem to the evidence that reveals it**

Different weaknesses in an Agent Skill surface through different kinds of eval evidence. A skipped step, a confusing instruction or an unhandled case shows up as a failed assertion, meaning a verifiable check the output missed. A misguided approach, badly organized output or an answer that is correct yet unhelpful comes to light through human feedback. The cause behind a failure is found in the execution transcript, which logs the whole run. Together these make up the three signals used to iterate on the skill.